Rate limiting, bot detection, email validation and prompt injection protection can be added to an application through a single skill in the Arcjet plugin for Claude. The code being protected need not be a web endpoint: besides HTTP routes, the listing names AI agent tool calls, MCP servers, background jobs and queue workers as targets. The skill that covers all of these is called `arcjet`.